Workspace creation is the moment when the choice gets made for a customer who has Legacy ZDR (Zero Data Retention) and wants Sealed Safety Data written to storage it owns. This applies on two platforms: Claude Models on Google Cloud (Anthropic managed) and Claude Platform on AWS. There, the customer makes a new workspace and, during creation, picks the beta option labeled **Enterprise Frontier Safeguards** (EFS).